**Why a queued approval doesn't count yet in Managed Agents**

An approval that appears on a Claude Managed Agents event stream may still be sitting in a queue, and the server is able to discard it. For that reason the asyncio reference loop for custom tools in the Python SDK (beta; Python 3.11+, `anthropic` 2.19.0+) takes no action on such a `user.tool_confirmation`. Its duplicate filter, keyed on `event.id`, also leaves unprocessed events unrecorded, so the same ID is handled if it arrives again once processed. The field that marks the difference is `processed_at`.

```python
if event.processed_at:
    seen.add(event.id)
elif event.type == "user.tool_confirmation":
    return  # only queued
```